A failing CI check on a freshly opened pull request doesn't have to be caught and repaired by hand when you work in the Code tab of the Claude desktop app. Once the PR exists, Claude Code keeps watch over the check results and is able to fix failures automatically. This is how Claude Code Desktop monitors pull request status.